**I'd like to time my own agent the way Anthropic did for its clock-in-the-prompt tests. Do I subtract tool execution?**

Keep it in. For the Claude Opus 5.5 elapsed-time experiments, an attempt's time is wall-clock time from its first request until the last request by any agent ends, tool runs included, averaged over the task's attempts.

To get a "typical task" figure, compute each task's ratio between the two configurations you're comparing, then take the median of those ratios across tasks. Anthropic reports ratios instead of minutes because the evaluation harness's own tools accounted for part of the time, and your tools will run at a different speed.